A logistics company's platform lead, Hana, fills in every step of the form to list the company's shipment-tracking plugin. At the last click she is refused, with a message saying that someone else got there first.

The message in the developer portal for Anthropic's directory (claude.ai/directory/manage) is **Already submitted by another organization**. The portal refuses **Submit for review** this way when a different organization has already submitted the same GitHub repository and the same folder.

Because Hana's organization owns the repository, her next step is to email `directory@anthropic.com`. One case takes a different route: if the earlier submission is one she made herself through the earlier Claude Console form, she should follow Anthropic's guide called "Move an earlier submission to the developer portal".